**Why would idle cleanup matter when I roll back self-hosted Claude Managed Agents?**

*I'm preparing to go back to our previous release, and a colleague mentioned "idle cleanup." What is it, and what's the risk?*

Idle cleanup is the feature of self-hosted Claude Managed Agents that deletes a session's `/workspace` files once that session has sat idle for a set time. A rollback can put you in two situations where it removes files that you still need. The first is running release 0.17.x or earlier. The second is the period after any restore of a database backup, regardless of which release you restore onto. Since a rollback can lead to either one, switching idle cleanup off is part of the preparation, before you redeploy the old release or restore.